Learning how a legacy system behaves takes both automated discovery and human context, according to Anthropic's September 2026 code modernization guide. By its account, Claude can handle much of the discovery, mapping dependencies and documenting forgotten workflows, but that work alone may miss part of the system's full behavior. Internal documentation and interviews with developers and business users can cover what is missing. For mining business rules with source citations that engineers then review, the guide points to three commands, `assess`, `map` and `extract-rules`, in the code modernization plugin.